Priya runs a small travel agency and spends much of her day working in Claude. She also keeps voice agents with ElevenLabs, and she would like to look after them from the same chat window instead of switching to another tab each time.

The ElevenLabs listing in the Claude marketplace, at claude.com/marketplace/plugins/elevenlabs, addresses this. Its tagline reads "Manage your ElevenAgents voice agents in your chat." ElevenAgents is the ElevenLabs product for creating AI voice and chat agents, and the plugin connects Claude to a user's ElevenLabs workspace so that the user can build with ElevenAgents without leaving the chat.

The listing page has an "Add to Claude" link. To get started, Priya has to sign in with ElevenLabs, since the workspace being connected is her ElevenLabs one.